A co-teacher needs to see at a glance what each of three groups is doing during each phase of a lesson, without flipping between three blocks of prose in the Word plan.

On the Word path of the `k12-lesson-differentiation` skill (anthropics/k12-teacher-skills), where documents are rendered from `differentiation.json`, parallel tier content goes in one `table` block. Its rows are phases or features, its columns are the tiers, and each cell holds about 25 words or fewer. She reads across a row to compare the groups at one point in the lesson.

Headings have rules on this path as well. Section titles are heading blocks, `h2` or `h3`, and not bold paragraphs. A scaffold prompt's short student-friendly subheading is an `h3` on its own line:

```json
{"type": "h3", "text": "Try this first"}
```